**My Go service already uses the beta Messages types. Is there a beta method for counting tokens, or do I have to go through the regular client?**

A beta method exists: `client.Beta.Messages.CountTokens` in Anthropic's Go SDK (anthropic-sdk-go). It counts tokens by calling POST /v1/messages/count_tokens, takes an `anthropic.BetaMessageCountTokensParams` value, and returns `(*anthropic.BetaMessageTokensCount, error)`.

```go
// params is an anthropic.BetaMessageCountTokensParams
count, err := client.Beta.Messages.CountTokens(ctx, params)
```

Token counting has its own params type, separate from the `anthropic.BetaMessageNewParams` that `client.Beta.Messages.New` takes. The non-beta counterpart, `client.Messages.CountTokens`, calls the same path but works with `anthropic.MessageCountTokensParams` and `*anthropic.MessageTokensCount`, so match the types to whichever client branch you call.